**Q: I've been coding with AI assistants for a while. My understanding is that Context7 just points you to documentation pages that you then open and read yourself. Is that right?**

No, that is mistaken. Context7, which is listed in the Claude marketplace, fetches up-to-date code examples and documentation directly into the context of a large language model (LLM), meaning the text that the model has available while it works. The material goes to the model itself. The Context7 listing claims three results from this: "No tab-switching, no hallucinated APIs that don't exist, no outdated code generation." The first of those claims addresses your question, since the listing says that you do not need to switch tabs.